**A teammate says ultracode can be switched on from the `/effort` slider in Claude Code. How? And why might I not see it there?**

Open the slider with `/effort`, press `Tab` to flip the **Ultracode** toggle, and then press `Enter` to apply the change. Ultracode is the setting that turns on automatic workflow orchestration: Claude plans a dynamic workflow, a script that coordinates many subagents, for each substantive task instead of waiting for you to request one.

As for a missing toggle, the `/effort` slider offers it only when ultracode is available. The slider is one of several routes to the setting, and typing `/effort ultracode` at the Claude Code prompt is another.